`deal-context.md` is the file where the cold-start-interview skill of Anthropic's corporate-legal plugin (claude-for-legal repository) stores the answers from per-deal setup, run with `--new-deal`. Its path is:

```
~/.claude/plugins/config/claude-for-legal/corporate-legal/deals/[code-name]/deal-context.md
```

The plugin's skills read two things: the plugin config, which holds the house approach, and `deal-context.md`, which describes the particular deal. If the two conflict, `deal-context.md` takes precedence.